Teachers using a lesson-planning site ask for a download button after Claude generates a worksheet with Agent Skills. The site's C# developer has a file ID in hand and has been hunting under `client.Messages` for a method that turns the ID into bytes.

Files are handled by the Files API, which has its own place in the official Anthropic C# SDK. It is reached through `client.Files`, and its types are in the `Anthropic.Models.Files` namespace:

```csharp
using Anthropic.Models.Files;
```

To fetch the output of Agent Skills, the developer calls `client.Files.Download(fileId)` with the file's ID and then calls `ReadAsStream()` on the response. That stream is what the download button serves. The message namespaces, `Anthropic.Models.Messages` and `Anthropic.Models.Beta.Messages`, hold request and response types for messages, so the Files API import is a separate line.